**Where "The response above may be incomplete" appears in `-p` output**

In Claude Code's non-interactive mode (`-p`), the output format determines where this message lands.

- **Default text output:** Claude Code prints the last block of text it still holds from earlier in the turn, then the message. If it holds no text, for example because it compacted the conversation mid-turn and cleared that text, the message prints alone.
- **`--output-format json` or `stream-json`:** the message is reported in the `result` field.

Before v2.1.219, text output contained only the message and dropped the response already produced.